Because MoneyGuide's output arrives as prose with the rounding already done, its numbers go into the advisor's prep document verbatim. Recalculating a value, deriving it again or rounding it a second time is off limits for Claude, and so is supplying its own figure where the planning platform gave none. The requirement belongs to `/pre-meeting`, the skill in Anthropic's Claude for Financial Advisors plugin that assembles client review meeting prep.